`ON_WORK_HOOK` is the policy hook of `../openshell/on-work.sh`, and it is where the `openshell-policy` quickstart (anthropics/claude-quickstarts) attaches. Because of that design, the poller, the sandbox lifecycle and the token handling stay those of the `openshell` quickstart, which runs Claude Managed Agents sessions' tools in NVIDIA OpenShell sandboxes. A team that adopts `openshell-policy` would own about 3,900 lines of Python in `src/agentpolicy/`, an 80-line hook and the policy files.